Whether a covered company reported overnight or pre-market, whether it beat or missed on revenue, EPS (earnings per share) or key metrics, and whether it raised, lowered or maintained guidance are the first things Claude is told to check when drafting an analyst's morning note. These checks make up Earnings & Guidance, one of three scan categories alongside News & Events and Market Context. Together the three form Overnight Developments, Step 1 of the morning-note skill in Anthropic's anthropics/financial-services repository.